Two purposes account for a human view of covered content under Access Transparency, which reports access by Anthropic personnel to Claude Platform customers through the Compliance API Activity Feed. One is a usage-policy or safety investigation. The other is the investigation of an incident that affects the customer's own organization. The `reason_code` field on the event shows which purpose applied: the first is labeled `safety_review`, and the second is labeled `incident_response`.